Google Sheets Skills - Automations.app is a plugin in the Claude marketplace. It is made by Automations.app and appears under the Databases category. According to its listing, the plugin consists of "12 Google Sheets skills for formulas, QUERY, lookups, cleanup, pivots, dashboards, forecasts, validation, imports, audits, and read-only Sheets API planning." The Sheets API planning named at the end of that description is specified as read-only.